**Q: I've been burning through my Claude Ultra plan's API credits each month, figuring that would push my Console organization into a higher usage tier. Nothing has moved. Why?**

Those credits don't help you climb. The API credits included with Claude Max, Ultra, and Team plans aren't counted toward advancing to a higher usage tier on Claude Platform. The only tier effect of claiming them is the floor you get by linking: at least the Start tier, or at least the Build tier when monthly credits are above $200 USD. Ultra's credit is $200 USD, so its floor is Start. Beyond that minimum, claiming the credits leaves your organization's tier where it was.